A property-inspection app attaches roof photos and PDF reports through storage links that expire after a short time. Whenever an inspector resumes a conversation, the backend signs fresh links, so the addresses in old messages differ from those sent originally. The developer wonders whether permanent links are required to keep Claude's earlier reasoning about the damage.

They are not required. On the Claude API, preserved thinking means sending earlier thinking blocks back with the history, and a prefix check confirms that the conversation before each block is unchanged. A rotated or re-signed URL for an image or document passes that check as long as it serves the same bytes. The backend can keep re-signing links on resume. What it has to ensure is that the new link points to the same file content, since the allowance covers only identical bytes.